A Windows systems administrator writes all her automation with cmdlets such as `Write-Host`. She wants Claude Code to run one of these commands after it writes a file, without translating anything into another shell's syntax.

On Windows, Claude Code can run an individual command hook in PowerShell. A command hook is a shell command triggered by an event, and adding `"shell": "powershell"` to it selects PowerShell for that hook:

```json
{
  "hooks": {
    "PostToolUse": [
      {
        "matcher": "Write",
        "hooks": [
          {
            "type": "command",
            "shell": "powershell",
            "command": "Write-Host 'File written'"
          }
        ]
      }
    ]
  }
}
```

She doesn't have to name the executable. Claude Code auto-detects `pwsh.exe`, the executable for PowerShell 7 and later, and falls back to `powershell.exe` for Windows PowerShell 5.1. The setting applies per hook, so she adds it to each one that should use PowerShell.